**Q: I took `cacheScope: "private"` on an MCP result to mean "never cache this". A colleague says caching is fine. Who's right?**

Your colleague, with one firm limit. In the Model Context Protocol 2026-07-28 schema, a result marked `cacheScope: "private"` MAY be cached and reused, but only within the same authorization context. Caches MUST NOT be shared across authorization contexts. For example, a different access token requires a different cache, so a `resources/read` result fetched with one token cannot be served from cache to a request made with another.

How long the cached copy stays fresh is a separate matter, set by the `ttlMs` hint in milliseconds. A `ReadResourceResult` with `"ttlMs": 60000` and `"cacheScope": "private"` is fresh for one minute within that one authorization context.